Thinking block clearing is the Claude API feature for overriding how a model treats thinking blocks from previous assistant turns. The default depends on the model: Claude Opus 4.5 keeps those blocks, for example, while Claude Haiku 4.5 has them stripped automatically. The override works in either direction, so a developer can strip blocks where the default keeps them or keep blocks where the default strips them.